**Why won't my C# message with an image and text compile? I get CS9174.**

*I used collection expressions everywhere, including `Content = [ ... ]` on my `UserMessageParam`. `Messages = [ ... ]` compiles fine, so what's different here?*

In the Anthropic C# SDK, a bare collection expression on a message's `Content` produces compiler error CS9174. When a user message holds several content blocks (images, documents, text, search results), spell out the type as `new List<ContentBlockParam> { ... }`:

```csharp
new UserMessageParam
{
    Content = new List<ContentBlockParam>
    {
        new ImageBlockParam { Source = new UrlImageSource { Url = "https://example.com/chart.jpg" } },
        new TextBlockParam { Text = "What is in this image?" },
    },
},
```

`List<T>` comes from `System.Collections.Generic`, so include that `using`. The outer `Messages = [ ... ]` on `MessageCreateParams` can stay as a collection expression.